The sponsor wants a shortlist by Friday, and site selection specialist Omar has hundreds of candidates with no good way to cut them down. He needs the likely best recruiters for his study design.

Through the Medidata connector in Claude, the Site Ranking service ranks sites by predicted enrollment rate, and Omar can query it in plain language. He can ask for the top n predicted high-performing sites for his core criteria, meaning the phase and indication of interest. He can narrow the question with more granular study criteria, including age, eligibility, and number of study arms. He can also ask, "Which sites rank in the top 25% for predicted performance based on my specified criteria?" Site Ranking is limited to subscribed customers of Medidata's Intelligent Trials/Study Feasibility application, and their subscription access must match any queries.